Claude Duet, the Anthropic app in which Claude works as a proactive agent, is used by its own team to build the product. Karan Ahuja leads that team at Anthropic. According to the company, he works with Claude Duet to schedule user interviews, has it partner with him on prototypes, and even uses it to ship code.